`experimental-claude-tag-2026-10-21` is the beta header value for the Claude Tag API, the Claude Enterprise beta for configuring and auditing Claude Tag (Claude as a teammate in Slack). Each request to the API has to carry this value in its beta header. The SDK and the `ant` CLI add it automatically, so only code that builds its own HTTP requests needs to set it.